Budget approval has just arrived for an auto-parts lookup assistant on the Claude API. The developer can finally push every test case through the model and then start tuning the prompt round by round. He followed a quality checklist back when he wrote the tests and considers that box ticked.

The eval health audit, a check that the cases, harness, metrics, grader and signal of an eval are sound, has two further checkpoints in Claude Platform's eval guidance. Run it once more before the first full paid pass of the eval, and before round 1 of a hillclimb, meaning the iterative process of changing a prompt or configuration to raise the score. This holds whether the eval was newly written or already existed.

A broken eval returns misleading numbers, and a hillclimb multiplies them. He reruns the audit before launching the full pass and before his first tuning round.